**Worked example: a Claude plugin marketplace on self-managed GitLab**

An Owner on a Claude Team plan wants to sync an organization plugin marketplace from the company's own GitLab instance at `gitlab.example.com`.

She begins in Organization settings > Git providers, because a GitLab configuration must exist before any GitLab marketplace can be added, even one on gitlab.com. The connection test stops at Reach host with "The connection was refused." A self-managed instance has to be reachable from the public internet over HTTPS, so the network team allows Anthropic's outbound IP addresses through the firewall. The next attempt reports "A secure connection couldn't be established," which usually signals a missing or wrong CA certificate, and correcting the certificate clears it.

Adding the marketplace then fails with "This URL isn't on a configured GitLab instance." Her URL used the alias `git.example.com`, and the hostname must match the configured one exactly.

Last, she reviews the entries in `marketplace.json` that point to private repositories outside the connected one. Sync can fetch a `url` or `git-subdir` source on the same GitLab host as the marketplace repository, so a second project on `gitlab.example.com` works. On gitlab.com, it would also need to sit under the same top-level group or user namespace.

Only two other private cases are supported: a repository on the organization's GitHub Enterprise host with its GitHub Enterprise App installed, and a github.com repository sharing the marketplace repository's owner. If a marketplace on a personal GitHub account was added on or after December 10, 2026, a private github.com source must also be in the marketplace repository itself, or the plugin is skipped.